**What happens when a prospect's file has gaps?**

A retired teacher sends her prospective advisor a partial scan of one statement. The page naming the firm that holds the account is missing, and the balance is too blurry to read. The advisor wonders how the summary should treat those holes.

In Anthropic's Claude for Financial Advisors plugin, the prospect-intake skill's prospect summary template has a fixed marker for them: "— not shown on file provided". It goes in place of a custodian or provider, a statement date or a holding that the supplied file doesn't show.

The total gets the same treatment. If any account's value couldn't be read, the marker replaces the dollar figure:

```markdown
**Total across all accounts:** $[X] — or "— not shown on file provided" if any account's value couldn't be read.
```

With one unreadable balance, the teacher's summary shows the marker for her total rather than a sum of the readable accounts.